Auto mode in Claude Code was improved in version 2.1.349, released December 16, 2026, for sessions connected to Anthropic directly. It began to also ask you about a command that it had blocked inside a subagent, a helper agent working within the session. The question came once the subagent had finished.